**The `Notice from <gateway hostname>` heading at sign-in**

A developer signing in through a Claude apps gateway may see a message headed `Notice from <gateway hostname>`, either on the browser verification page or on the terminal's interactive sign-in screen. Displaying it depends on Claude Code v2.1.319 or newer running on all gateway replicas, and the terminal display additionally depends on that version or newer being installed locally. The message itself is whatever the administrator wrote in the `login_notice` key of `gateway.yaml`.